An engineering manager wants a weekly count of how many security scans were kicked off for each codebase, and so far she relies on teammates posting in chat whenever they start one. The Compliance API activity feed offers a direct record. Whenever a Claude Code Security scan is started, `GET /v1/compliance/activities` lists a `claude_code_security_scan_created` activity. Two fields matter for her report: `scan_id` is the tagged ID of the scan that was created, and `scan_project_id` is the tagged ID of the scan project that the scan belongs to. Grouping entries by `scan_project_id` gives starts per project. A page of results can hold fewer than `limit` activities while `has_more` is `true`, so her script should continue until `has_more` is `false`.

```
GET /v1/compliance/activities?activity_types[]=claude_code_security_scan_created
```